**We're planning to speed up our Claude batch jobs with `speed: "fast"`, and maybe combine it with our Priority Tier commitment. Any gotchas?**

Both combinations are off the table. Claude fast mode, the `speed: "fast"` option that raises output tokens per second by up to 2.5x, is not available with the Batch API. It is also not available with a Priority Tier commitment.

Fast mode is offered through two products. In the Messages API you set `speed: "fast"` on the request, and in Managed Agents you set it on the agent's model object, in each case with a model that supports fast mode on your platform. Plan your Batch API jobs without it.